Only one of the four current Claude models starts at `high` effort on the Claude API, and that is Claude Fable 5.2. The other three, Claude Haiku 5.5, Claude Sonnet 5.6, and Claude Opus 5.6, start at `medium`. Effort is the parameter that steers how much a model chooses to think, a mode named adaptive thinking. Fable 5.2, Opus 5.6, and Sonnet 5.6 have that mode always on, and Haiku 5.5 supports it.